**An existing tunnel doesn't exempt new machines from network preparation**

Even when a Claude Enterprise MCP tunnel is already serving from one location, the next location starts with its own preparation. The newcomer needs an entry on the IP allowlist and its outbound connections in place before you deploy the chart or prepare a deployment directory. Which checklist applies depends on the deployment method: the Helm prerequisites for an added cluster, the Docker Compose prerequisites for an added host.